Attribution makes no exception for a dry run: a Claude API request tagged with a customer's user profile ID is credited by Anthropic to that customer. This is why a platform keeps the content harmless when it tries out Enterprise Frontier Safeguards (EFS). If the platform holds the bucket, it confirms the setup by sending such tagged requests through the workspace with EFS on, and these are its verification test requests.